# Design note: an admin tool for environments, built on the Anthropic Rust SDK (beta)

This note maps the screens of an internal admin tool to beta methods of the Anthropic Rust SDK. Return types are those obtained by awaiting each call.

**Environment screens** use `client.beta().environments()`. The index calls `list(EnvironmentListParams)`, `GET /v1/environments`, and renders a `Page<BetaEnvironment>`. The "new" form calls `create(EnvironmentCreateParams)`, `POST /v1/environments`. The detail view calls `retrieve(EnvironmentRetrieveParams)` with GET, and the edit form calls `update(EnvironmentUpdateParams)` with POST, both on `/v1/environments/{environment_id}`. These three return `BetaEnvironment`.

**Archive and Delete buttons** are both possible for environments. `archive(EnvironmentArchiveParams)` calls `POST /v1/environments/{environment_id}/archive` and returns `BetaEnvironment`. `delete(EnvironmentDeleteParams)` calls `DELETE /v1/environments/{environment_id}` and returns a different type, `BetaEnvironmentDeleteResponse`.

**The button pair cannot be reused for Managed Agents agents.** `client.beta().agents()` lacks a `delete` method, so an agent row gets Archive only. That button calls `archive(AgentArchiveParams)`, `POST /v1/agents/{agent_id}/archive`, which returns `BetaManagedAgentsAgent`.

**The self-hosted work panel** uses `client.beta().environments().work()`. Its summary comes from `stats(WorkStatsParams)`, `GET /v1/environments/{environment_id}/work/stats`, typed as `BetaSelfHostedWorkQueueStats`. Its table comes from `list(WorkListParams)`, `GET /v1/environments/{environment_id}/work`, typed as `Page<BetaSelfHostedWork>`. Opening a row calls `retrieve(WorkRetrieveParams)` and saving one calls `update(WorkUpdateParams)`. These are a GET and a POST on `/v1/environments/{environment_id}/work/{work_id}`, and each returns `BetaSelfHostedWork`.